**When the `--defer-shutdown-max-min <n>` window ends**

`--defer-shutdown-max-min <n>` lets a Claude Code self-hosted runner keep its sessions for at most `n` minutes after the first stop signal. Once those minutes run out, the runner releases every session it still holds, whether idle or not. A session in the middle of a turn is released only after the turn ends, plus up to 60 seconds more for that turn's background tasks. Each released session resumes on a fresh runner when its user sends their next message. The flag requires Claude Code v2.1.238 or later; self-hosted environments are in public beta on Team and Enterprise plans.